**My understanding is that I only need to register one time for the Claude on Google Cloud webinars, not for every session. Correct?**

That's right as far as hearing about sessions goes. For the "Build faster with Claude on Google Cloud" webinar series from Anthropic and Google Cloud, you sign up once and are then sent the details for each upcoming session in the series. The lineup is not fixed, either: new topics are added throughout the year, so that one sign-up keeps bringing information about later sessions as the series grows.